**Zoom WebSockets and webhooks: connection, state and latency**

Zoom WebSockets, as compared in the `setup-zoom-websockets` skill of the Zoom plugin for Claude, use a persistent, bidirectional connection. They are stateful, meaning the connection is maintained, and their latency is lower because there is no HTTP overhead. Zoom webhooks are described the opposite way: each one is a one-time HTTP POST, delivery is stateless with every event independent, and latency is higher because a new connection is made per event.